Newly in charge of a ski resort's guest-messaging agents, an engineer wants the whole picture. The plan she gets lists one update, so she has been opening each file by hand to learn what else the project manages and what the complete values are.

`ant apply`, the `ant` CLI command (version 1.30.0 or later) that creates and updates Claude API resources such as agents, environments and deployments from files, has a flag for this. `--verbose`, or `-v` for short, adds unchanged resources to the plan and shows field values in full.

Since she only wants to look, she pairs it with `--dry-run`, which prints the plan and exits without applying anything or writing the lockfile, `claude-lock.json`:

```bash
ant apply --dry-run --verbose .
```

Writing `ant apply --dry-run -v .` gives the same result.